Reports is a group of four Zoom Phone API endpoints, and the Zoom plugin's `granular-scopes.md` reference (anthropics/knowledge-work-plugins) gives each a read scope of its own. `phone:read:sms_charges` belongs to the SMS/MMS charges usage report, `phone:read:fax_charges` to the fax charges usage report, `phone:read:call_charges` to the call charges usage report and `phone:read:operation_logs` to the operation logs report. These granular OAuth scopes are listed only in `:admin` and `:master` forms.